Running an online bicycle shop, Hana wants an assistant that does more than chat. It should connect to the functions her store already has, do arithmetic, and help her query her database. The Claude Cookbooks, Anthropic's collection of code and guides in anthropics/claude-cookbooks, cover this in the category Tool Use and Integration. Its subject is tool use: integrating Claude with external tools and functions to extend its capabilities. Three notebooks are listed there:

- Customer service agent: `tool_use/customer_service_agent.ipynb`
- Calculator integration: `tool_use/calculator_tool.ipynb`
- SQL queries: `misc/how_to_make_sql_queries.ipynb`

The first two sit in the `tool_use` folder. The SQL notebook belongs to the same category in the README but is stored in `misc`, so Hana's developer should look for it there.